To help a blind teammate, Wei put the screen reader option into the shared repository's Claude Code project settings. After an October update, the teammate reported that the option no longer took effect.

The cause is where the setting lives. The Claude Code 2.1.307 release notes (October 21, 2026) recorded a change in force since 2.1.305: the `axScreenReader` setting, and `CLAUDE_AX_SCREEN_READER` inside a settings `env` block, apply only when they come from one of three places:

- user settings
- managed settings, which an organization controls
- settings passed with the `--settings` flag

A project's settings file is not on that list. The fix is for the teammate to move `axScreenReader` into their own user settings or supply it through `--settings`. An administrator can also deliver it through managed settings.